Domain for Anything by WeInc, a plugin in the Claude marketplace, points a domain the user owns at a page such as a Notion page or a Shopify store by way of one DNS change. WeInc's listing states that email on the domain keeps working after this is done, so by WeInc's account the domain continues to handle email once it has been pointed at the new destination.